An edit that substitutes text should go ahead only when the target string appears exactly once in the file. Zero matches is an error, and so is any count above one, so the application's handler reports a failure in both situations. Claude provides the file as `path`, the text to find as `old_str` and the replacement as `new_str`. In the Claude API's text editor tool, `text_editor_20250728`, this single-occurrence edit is the `str_replace` command.